**`bundles.repositories` for Claude Tag (Anthropic TypeScript SDK, beta)**

The beta resource `client.beta.organization.claudeTag.bundles.repositories` in the Anthropic TypeScript SDK covers the repositories of a Claude Tag bundle. Its `retrieve` method reads them with GET /v1/organizations/claude_tag/bundles/{bundle_id}/repositories, and its `update` method changes them with POST on that path. Both expect `bundleID` first and return `BetaClaudeTagBundleRepositories`. The resource has no further methods.

```typescript
const repos = await client.beta.organization.claudeTag.bundles.repositories.retrieve(bundleID, { ...params });
const updated = await client.beta.organization.claudeTag.bundles.repositories.update(bundleID, { ...params });
```